**Is every Managed Agents `event_start` guaranteed to end with an `agent.message`? I planned to clear my spinner only on that event.**

Only on a normal turn. With live previews on, a normal Claude Managed Agents turn follows a fixed order:

1. `session.status_running`
2. `span.model_request_start`
3. `event_start`
4. any number of `event_delta` events
5. the buffered `agent.message`
6. `span.model_request_end`

When the turn errors or is interrupted, step 5 may never happen, and a spinner waiting on it would stay on screen. `span.model_request_end` still arrives in those cases, so make it your fallback: on seeing it, close any preview that has not been reconciled, meaning not yet matched to and replaced by its buffered message.